A user-level Claude Code install of Tres Finance's ERP rule guidance goes into `~/.claude/skills/erp-rule-suggestions/`, and a project-level install goes into `/path/to/project/.claude/skills/erp-rule-suggestions/`. Either way the steps are to make the folder with `mkdir -p` and then copy one file, `SKILL.md`, into it. For the user-level location the commands are:

```bash
mkdir -p ~/.claude/skills/erp-rule-suggestions/
cp SKILL.md ~/.claude/skills/erp-rule-suggestions/
```

The file being copied is the definition of `tres-erp-rule-suggestions`, a skill in the TRES Finance plugin.